`index.upsert` writes each batch of vectors into the Pinecone index in the February 2024 Claude Cookbook Python notebook "Retrieval-augmented generation using Pinecone". Its `vectors` argument receives a list made by zipping unique IDs, embeddings and metadata dictionaries. The metadata keeps the original description text. Here `res` is the Voyage embedding result for the batch, and `i` and `i_end` are the batch bounds:

```python
embeds = [record for record in res.embeddings]
ids_batch = [f"description_{idx}" for idx in range(i, i_end)]
metadata_batch = [{"description": description} for description in descriptions_batch]
to_upsert = list(zip(ids_batch, embeds, metadata_batch, strict=False))
index.upsert(vectors=to_upsert)
```